In the first week of term, students tell Rosa, a college's learning technology coordinator, that opening Claude from their course page sometimes goes nowhere. She wants to see how many attempts begin and how many finish.

The Claude Compliance API logs LTI events in its activity feed. `lti_launch_initiated` marks the start of an LTI launch, and `lti_launch_success` marks a launch that completed successfully, so Rosa can compare the two.

Changes to the integration itself have their own types. `lti_platform_created` and `lti_platform_updated` are recorded when Anthropic staff create or update an LTI platform integration on the organization's behalf. Including them shows Rosa whether the integration was set up or modified around the time the trouble began.

```http
GET /v1/compliance/activities?activity_types[]=lti_launch_initiated&activity_types[]=lti_launch_success&activity_types[]=lti_platform_updated
```